**Q: I'm nervous about running DELETE on Confluence pages. It wipes them for good, doesn't it?**

A plain delete does not. In the Confluence Cloud v2 API, `DELETE /api/v2/pages/{id}` is a soft delete that moves the page to the trash, as documented in the `confluence-api` skill reference in Anthropic's `claude-tag-plugins` repository.

Permanent removal needs the boolean `purge` parameter, and using it requires admin:

```
DELETE /api/v2/pages/{id}?purge=true
```

The endpoint has a second boolean parameter, `draft`, which is used to delete a draft. So the call to be careful with is the one that sets `purge`, since that deletion is permanent.